A radio station's playlist-notes job is a shell script, and its author wants to call Claude with cURL and AWS credentials. She signs in through SSO on her laptop, while the studio machine uses a long-term IAM user.

Claude Platform on AWS accepts SigV4-signed requests. The cURL `--aws-sigv4` value has the format `aws:amz:<region>:<service>`, and the service name is `aws-external-anthropic`. For an endpoint in `us-west-2`, the flag is:

```bash
--aws-sigv4 "aws:amz:us-west-2:aws-external-anthropic"
```

That region must match the one in the endpoint URL.

The two machines differ in one header. Temporary credentials, such as IAM roles, SSO or STS, require `x-amz-security-token`, so the laptop must send it. With long-term IAM user credentials it is omitted, so the studio machine leaves it out. If the script is later rewritten with an SDK, the SDK clients handle this header automatically based on the credential source.